External Contacts is a set of five Zoom Phone API endpoints, and the granular OAuth scopes reference in the Zoom plugin (anthropics/knowledge-work-plugins) gives each a scope in `:admin` and `:master` form. `phone:read:list_external_contacts` belongs to "List external contacts" and `phone:read:external_contact` to "Get external contact details". For changes, `phone:write:external_contact` adds a contact, `phone:update:external_contact` updates one and `phone:delete:external_contact` deletes one.